**Q: My bar chart's axis starts at 80. I believe `/validate-data` from Anthropic's Data Analyst plugin is set up to question that. Correct?**

A: Yes. When an analysis includes charts, the validate-data skill has Claude check that axes start at appropriate values, and it specifies zero for bar charts. An axis that begins at 80 also falls under its question about whether truncated axes, inconsistent intervals or 3D effects distort perception. The visualization step has three further checks: whether scales are consistent across comparison charts, whether chart titles accurately describe what is shown, and whether the visualization could mislead a quick reader.